Aaliyah, a textile designer, saw one generative piece built on a shared template and asked whether hers would just be a recolored copy.

It shouldn't be. The algorithmic-art skill in the anthropics/skills repository divides the `templates/viewer.html` template into fixed and VARIABLE parts, and tells Claude to customize the variable ones for each artwork. Those are the entire p5.js algorithm (its setup, draw and classes) and the parameters object, which defines what the art needs. The sidebar's Parameters section also varies: how many controls there are, what the parameters are called, the min, max and step values of the sliders, and the control types, such as sliders or inputs. Finally, the Colors section is optional and decided by the art's needs.

So Aaliyah's piece keeps the shared frame, while the drawing code and its adjustable settings are written for her request.